CONEP resolutions, clinical research guidance, legislation and guidance are listed for Brazil's ANVISA. Drug/device laws, regulatory notices, drug safety communications, announcements and guidance are listed for Taiwan's TFDA/CDE, while clinical trials, notifications, guidance, reviews and drug/biologic/device regulations are listed for South Korea's MFDS. All three collections belong to the English-translated databases that Enterprise accounts can search in Rhizome AI, as stated on that plugin's Claude Marketplace page.